**Q: I assumed a CLAUDE.md holds only long-lived conventions, and that sprint work stays out of it. Is that how Anthropic's example does it?**

No, Anthropic's example includes current work. The sample project-level CLAUDE.md in the guide "Scaling agentic coding across your organization" ends with a heading for exactly that:

```markdown
## Current Sprint Focus
- Implementing distributed task execution
- Focus on fault-tolerance and recovery patterns
- All scheduling logic requires unit tests + integration tests
```

These bullets state what the team is building at the moment (distributed task execution), what it is prioritizing (fault-tolerance and recovery patterns), and a testing requirement: scheduling logic needs both unit tests and integration tests. In the sample file, written for a cloud task scheduler, this heading comes after Development Environment, Claude Code Guidelines and Architecture Notes.